**What does the Claude Platform Skills API let me manage over HTTP?**

It manages two things: skills, and the versions of each skill. A skill is a package of agent instructions built around a `SKILL.md` file. The API has eight endpoints under `/v1/skills`, with create, list, get and delete at each level:

```
POST   /v1/skills
GET    /v1/skills
GET    /v1/skills/{id}
DELETE /v1/skills/{id}
POST   /v1/skills/{id}/versions
GET    /v1/skills/{id}/versions
GET    /v1/skills/{id}/versions/{version}
DELETE /v1/skills/{id}/versions/{version}
```

The first four act on skills themselves. The last four act on versions and are nested under the ID of the skill that owns them.